**Q: So I defined my own tool, asked Claude a question, and got no answer, just `stop_reason: "tool_use"`. Did the Claude API request fail?**

Nothing failed. That stop reason means Claude is calling a client tool, one that runs in your application, and needs the outcome from you. The response contains one or more `tool_use` blocks describing the calls.

The exchange takes two requests. The first yields the `tool_use` blocks. Your code then runs the operation, and a second request returns the output in a `tool_result` block so Claude can write its reply. With a `get_weather` tool, Claude might call it with `{"location": "San Francisco, CA"}`; you look up the weather, send "15 degrees Celsius, partly cloudy" as the result, and Claude answers the original question using it.